**Converting an existing batch call to use a beta**

*We have working Ruby code calling `client.messages.batches.create(requests: requests)` against the Claude API. Now the requests depend on a beta feature. What's the smallest diff?*

Two edits. Switch the namespace from `client.messages.batches` to `client.beta.messages.batches`, and add a `betas:` argument next to `requests:`:

```ruby
batch = client.beta.messages.batches.create(
  betas: betas, # the beta names your feature needs
  requests: requests
)
```

Here `betas` and `requests` are your own variables. Placement matters: in the Claude Ruby SDK, `betas:` is an argument of the call itself, at the same level as `requests:`. Message Batches that use no beta feature can stay on the regular `client.messages.batches` namespace. Store `batch.id` just as before, since a batch can take up to 24 hours.